The Chat SDK × Claude Managed Agents quickstart treats the `useChat` conversation ID as the Managed Agents session ID itself. It therefore keeps no mapping table and no database. Its sidebar is built from `sessions.list`, and past transcripts are replayed from `sessions.events.list`, which reads the session's event log. Two of the app's routes forward to the Managed Agents API: one lists and creates sessions, and the other replays history.

```
GET/POST /api/sessions ──▶ /v1/sessions (list, create)
GET /api/history       ──▶ /v1/sessions/{id}/events (replay)
```